Finding out which files belong to a particular Claude Managed Agents session (beta) is a request to the files endpoint, `https://api.anthropic.com/v1/files`. The session ID is passed in the query string, under the parameter name `scope_id`. Alongside the API key and the `2026-10-21` version header, the GET request carries the `managed-agents-2026-04-01` beta header. Here is the raw HTTP call in cURL:

```bash
curl "https://api.anthropic.com/v1/files?scope_id=$SESSION_ID" \
  -H "x-api-key: $ANTHROPIC_API_KEY" \
  -H "anthropic-version: 2026-10-21" \
  -H "anthropic-beta: managed-agents-2026-04-01"
```